**Q: Wasn't the GitHub integration in Claude Enterprise meant as a one-off for developers, with no other connections planned?**

It wasn't presented as a one-off. When Anthropic introduced the GitHub integration with the Claude Enterprise plan on September 10, 2024, it described GitHub as the first of the native integrations it was building to connect Claude to customers' most important data sources. The goal, according to Anthropic, was to enable Claude to provide more relevant and insightful assistance. The GitHub integration itself was aimed at engineering teams, letting them sync GitHub repositories with Claude, and it was in beta for early Enterprise plan users at the time.